**Retrieve a Memory with curl on Amazon Bedrock**

Retrieve a Memory, the beta Claude API endpoint that fetches one text document from a memory store, can be called on Amazon Bedrock with curl. The documented call authenticates with AWS SigV4 through `--aws-sigv4`, passes the access key pair with `--user`, and sends the session token in `x-amz-security-token`:

```bash
curl https://bedrock.$AWS_REGION.amazonaws.com/anthropic/v1/memory_stores/$MEMORY_STORE_ID/memories/$MEMORY_ID \
    -H 'anthropic-version: 2026-10-21' \
    -H 'anthropic-beta: managed-agents-2026-04-01' \
    --aws-sigv4 "aws:amz:$AWS_REGION:bedrock" \
    --user "$AWS_ACCESS_KEY_ID:$AWS_SECRET_ACCESS_KEY" \
    -H "x-amz-security-token: $AWS_SESSION_TOKEN"
```